A test that depends on a live website cannot run in a grading container that reaches nothing but internal package mirrors, and three reference solutions also fail in that environment. Anthropic's Claude Opus 5.5 and Claude Sonnet 5.5 coding runs were graded that way, which removed four of 482 problems. What remains is the 478-problem count used in their SWE-bench Pro figures and in the Claude Fable 5.1 and Claude Sonnet 5 figures placed beside them.